**Q: Can I add the expected file size to `download_started`, and pass a multi-line stack trace as the failure reason?**

Neither is allowed. In the Claude API's browser use tool (`browser_toolset_20260801`), each download entry in the `state_changes` array of a `browser_state` block carries only the fields its `type` declares. `size_bytes` and `path` belong to `download_completed`, `error` belongs to `download_failed`, and `download_started` has just `download_id` and `url`.

The values have limits too:

- `size_bytes` is a non-negative integer.
- `download_id` can't be empty.
- `download_id`, `url`, `path` and `error` are each capped at 4,096 characters.
- None of those four strings may contain control characters or Unicode line or paragraph separators.

Newlines are control characters, so reduce the failure reason to a single line within the cap before putting it in `error`.